Moving an image-reading feature from the Claude API to another AWS route can call for three adjustments: replacing `url` and `file_id` sources with base64 data, holding every image to 5 MB base64-encoded, and fitting the full request into a lower total size. Image support itself gives no reason to switch models, as all Claude models accept images there. Those rules describe vision in the Messages API on Amazon Bedrock (bedrock-runtime).